**Mid-turn consultation versus grading an answer**

Claude Managed Agents (beta) agents that handle questions singly, such as tutoring solvers or support agents, should not have their answers redone, voted on or graded by additional agents or model calls. Consultation that the agent itself initiates in the middle of its turn falls outside that category. It is weighed as its own decision, apart from the rule against extra checking passes. The feature behind this mid-turn consultation is the advisor.